**Q: I haven't connected 1Password to Claude. Do I have to set that up before Agentic Mode protects my vault?**

No. Agentic Mode is the 1Password browser extension's lockdown that protects your vault whenever an AI agent controls the browser, and it is on by default at the extension level. It works even if you have never set up 1Password for Claude, the beta integration for paid Claude plans on macOS that lets Claude sign in with logins you approve.

To verify it, open the 1Password extension. You can do that at any time, either to confirm that Agentic Mode is active or to cancel the current task.